**Q: Aren't Claude skills just saved text instructions? I assumed they couldn't run anything.**

They can go well beyond text. A custom Claude skill may be only a few lines of instructions, but more advanced skills attach executable code files to skill.md, the skill's core file, so that Claude can run code. Anthropic's own document skills work this way: they use Python (with pandas, numpy and matplotlib), JavaScript/Node.js, packages that help with file editing, and visualization tools.

Be cautious when adding scripts, and begin with basic Markdown instructions before bringing in complex code. Skills need code execution enabled. They are available on Free, Pro, Max, Ultra, Team and Enterprise plans, and in beta for Claude Code users and for API users using the code execution tool.